A tech lead at a travel agency has rated two cleanup jobs for how much they slow the team, how dangerous they are to ignore and how hard they are to fix. He now needs a single number per job so that he can sort them.

The `tech-debt` skill in Anthropic's Engineering plugin, from the GitHub repository anthropics/knowledge-work-plugins, gives the formula, with Impact, Risk and Effort each scored 1-5:

```
Priority = (Impact + Risk) x (6 - Effort)
```

Subtracting Effort from 6 inverts it, so easier fixes get a larger multiplier. Suppose splitting the monolith scores Impact 5, Risk 4 and Effort 5: (5 + 4) x (6 - 5) = 9. Fixing flaky tests scores Impact 3, Risk 3 and Effort 2: (3 + 3) x (6 - 2) = 24. The test fix ranks first.